Using `speed: "fast"` on the Claude API doesn't always require an access request first. Whether the request can be skipped depends on the model and on the organization's usage tier: certain models, on qualifying tiers, come with a default fast mode rate limit. Release status is a separate point, and on Claude Opus 5 the status of fast mode is research preview.